**Someone suggested we recruit "champions" for our Claude Enterprise rollout. How many, and what do we owe them?**

Champions are enthusiastic early adopters who help drive adoption across their own teams. Anthropic's Claude Enterprise administrator guide recommends choosing 2–3 of them per department or team.

Give them early access to Claude and advanced training so they're ahead of their colleagues. Supply talking points and demo guidance they can use when showing it to others. Set up a champions Slack channel or Teams group where they can support one another. Finally, recognize and reward what they contribute to adoption. Champions also staff office hours, the drop-in sessions where users bring real work and get hands-on help, so that preparation gets used.